The login page of a bicycle-repair booking app now lets customers use their Claude account. After approval the browser returns to the server, but swapping the returned code for an ID token fails. The developer can't tell whether the URL or the app's own credentials are wrong.

This login, called signing in with Claude, is a beta feature built on Claude Platform OAuth. Every sign-in is an OpenID Connect authorization code flow with Proof Key for Code Exchange (PKCE), with Anthropic as the OpenID provider. The OAuth endpoints and parameters reference, at https://platform.claude.com/docs/en/manage-claude/oauth-apps/endpoints-and-parameters, addresses three things: endpoints, client authentication, and errors. The developer can compare the URL against the endpoints, check how the app authenticates as a client, and look up the error received. Endpoints, parameters, and behavior can change while the feature is in beta.